**Call Control operations in the Zoom Contact Center API**

Call Control is a tag, or group of endpoints, in the Zoom Contact Center API. The reference file in the rest-api skill of the partner-built Zoom plugin (repository anthropics/knowledge-work-plugins) lists three operations under it. `engagementRecordingControl` controls an engagement's recording, `userControl` performs command control of a user, and `Listuserdevices` lists a user's devices. Each one uses a different HTTP method.

```
PUT  /contact_center/engagements/{engagementId}/recording/{command}   engagementRecordingControl
POST /contact_center/users/{userId}/commands                          userControl
GET  /contact_center/users/{userId}/devices                           Listuserdevices
```